Gwen's Claude Code add-on pops up a brief notice when a deployment finishes. Colleagues say it disappears before they look back at the screen, and when three deployments finish together, some people see only the last notice.

The add-on is a mod, a plugin with event hooks, and the notice is a toast shown with `$.ui.toast`. A toast is shown for 4 seconds unless you pass `{ timeoutMs }`, so `{ timeoutMs: 10000 }` keeps it up for ten seconds.

The missing notices have another cause. In the classic renderer, a mod's newer toast can take the place of its older one that is showing or waiting to show. Gwen should combine results that finish together into a single toast so that classic renderer users see all of them.